**One set of headers for every archive on an origin**

When several plugin archives share the marketplace URL's scheme, host, and port, a single setting can authenticate all their downloads in Claude Code. The place for it is the marketplace's `url` source, such as an `extraKnownMarketplaces` entry. Archives on a different origin don't get these headers. If the headers come from a `headersHelper` command, available in v2.1.238 or later, Claude Code runs it ahead of every `marketplace.json` fetch and every archive download on that origin, with one run's output reusable for as long as 60 seconds.